`'cacheControl' => ['type' => 'ephemeral']` goes on the last text block of the `system:` array to set up prompt caching of a long system prompt in the Anthropic PHP SDK. The idiomatic way to write these blocks is array-shape syntax with camelCase keys. Changing the value to `['type' => 'ephemeral', 'ttl' => '1h']` gives the cache a 1-hour TTL (time to live).

```php
$message = $client->messages->create(
    model: 'claude-opus-5-6',
    maxTokens: 16000,
    system: [
        ['type' => 'text', 'text' => $longSystemPrompt, 'cacheControl' => ['type' => 'ephemeral']],
    ],
    messages: [['role' => 'user', 'content' => 'Summarize the key points']],
);
```